**Input token fields in `usage`**

`input_tokens`, `cache_creation_input_tokens` and `cache_read_input_tokens` are three fields of the `usage` object in a Claude Messages API response, and their sum is the total input tokens for the request. `cache_creation_input_tokens` counts the input tokens used to create the cache entry. `cache_read_input_tokens` counts the input tokens read from the cache. Both cache counts can be null. A related field, `cache_creation`, gives a breakdown of cached tokens by TTL.